A storage engineer at a logistics company archived an old Claude workspace last week and now sees no fresh files arriving in the bucket her company owns and registered with Anthropic. She wonders whether something broke.

Anthropic's Compliance API can answer this. Its activity feed, `GET /v1/compliance/activities`, logs `org_external_storage_draining` when External Storage (a bucket the organization owns and has registered) begins draining. Draining starts when the workspace update or archive that detached the storage leaves no workspace using it. Once that detach takes effect, no new data goes to the bucket, while the data already there is kept until it expires. If the organization instead updated its External Storage, the entry is `org_external_storage_updated`. She can request both types to tell the cases apart:

```http
GET /v1/compliance/activities?activity_types[]=org_external_storage_draining&activity_types[]=org_external_storage_updated
```